Helen administers laptops for a research lab whose Claude desktop app is routed through an LLM gateway, the proxy her organization runs in front of the model provider. A researcher wants to work on code that lives on a compute server by connecting to it from the app, and the connection isn't available to him.

What he needs is an SSH session from the desktop app, and with a gateway configuration two conditions apply. First, the app must be Claude Desktop v1.40609.0 or later. Second, SSH sessions are off by default. They are turned on by listing the allowed hosts in the `sshHostAllowlist` key of the third-party inference configuration, which is the configuration that holds the app's gateway routing. Either the user or an administrator can add the hosts, so Helen checks his version and adds the compute server to that key.